An engineering director is preparing a budget request for an AI coding assistant, and his finance partner asks whether any real company has put a meaningful volume of machine-suggested code into use. He needs one concrete figure with a time frame attached.

Anthropic's customer story on Ramp, the financial operations platform, supplies one. According to the story, Ramp implemented more than 1 million lines of AI-suggested code in 30 days using Claude Code, Anthropic's command-line coding tool. The story lists this as "1+ million lines of AI-suggested code implemented in just 30 days" and elsewhere describes Ramp's engineers as processing over one million lines of AI-suggested code monthly. When citing the number, the director should attribute it to Anthropic's account of Ramp and keep the 30-day window, since the figure describes Ramp's own usage.